The ad-manager skill in Anthropic's Small Business plugin contains a firm reporting rule for Claude: "Never publish one blended figure." A blended figure here means a single number that merges what the ad platform reports with what the CRM (customer relationship management system) records. The stated reason is that owners forward these numbers to partners and lenders.